# Worked example: preparing a Docker Compose upgrade of self-hosted Claude Managed Agents

A team runs self-hosted Claude Managed Agents on Docker Compose with one extra file, `docker-compose.egress.yml`, and is preparing release 0.20.0.

The operator starts with the terminal where Compose commands will run:

```bash
unset ANTHROPIC_BASE_URL ANTHROPIC_API_KEY ANTHROPIC_AUTH_TOKEN
export COMPOSE_FILE=docker-compose.yml:docker-compose.egress.yml
umask 022
```

The first line matters because Compose would hand those values to the server, which would use them for model calls. The second names every Compose file, including the base file. A `docker-compose.override.yml` would belong in that list too, and a custom project name would be exported as `COMPOSE_PROJECT_NAME`. The third line is there because this operator's umask is stricter than `022`, which would keep the new stack from starting.

Next, the operator places the new archive in a permanent directory, since the new stack runs from that location. With the old stack still running, the operator changes to its Compose directory, the one holding its `docker-compose.yml`, and runs the following. `<directory>` is the full path of the permanent directory, and `<archive>` is the file name without `.tar.gz`.

```bash
releases="<directory>"
tar -xzf "$releases/<archive>.tar.gz" -C "$releases" &&
sh "$releases/<archive>/compose/keep-names.sh" && cp .env compose.config.yaml "$releases/<archive>/compose/"
```

`keep-names.sh` writes the database and volume names into `.env`, which lets the new stack locate the existing data.

Two kinds of customization remain. The team once added a Compose file of its own, so the operator copies it over and verifies that its relative paths still work. The team also edited one of the other files shipped in the old archive. That edit is made again by hand in the new version of the file, because copying the old file would throw away the new release's changes.